An analytics engineer owns his company's definition of active users, and he distrusts screenshots of charts that show up in chat with no explanation. Each time one appears, he has to track down whoever made it and ask what was included.

Charts from Claude Tag come with their own explanation. When Claude Tag is connected to the data warehouse and someone asks it for a metric in a thread, Claude runs the query and posts two artifacts there: the chart and the query that produced it. Because the query arrives alongside the chart, the engineer and anyone else who owns the metric can read how the number was counted, right in the thread where it was requested.